Ben, a solo developer, has a small and reasonable answer format for his repository audit script, yet runs still fail now and then. His instruction to the agent reads, in full, "look at the code and tell me stuff."

The script relies on structured outputs in the Claude Agent SDK, where a JSON Schema sets the shape of the agent's final answer and the SDK validates it. The schema describes the shape, but the prompt still has to say what the job is. An ambiguous prompt makes it harder for the agent to know which output to produce, and an ambiguous task is one typical reason that generation fails. Ben should write a clear request that lines up with his fields. For a schema listing TODO text, file, line and author, a fitting prompt is "Find all TODO comments in this codebase and identify who added them".